**`BetaFallbackState`**

`BetaFallbackState` is the object in which the Anthropic Python SDK's refusal-fallback middleware, `BetaRefusalFallbackMiddleware`, records the model that accepted a request. The middleware retries a refused Claude Fable 5 turn on a fallback model such as Opus 4.8, and the state remembers the outcome. Create it once and reuse the same instance across turns, so that follow-up turns stay pinned to the accepting model.

```python
from anthropic import Anthropic, BetaFallbackState, BetaRefusalFallbackMiddleware

client = Anthropic(
    middleware=[BetaRefusalFallbackMiddleware([{"model": "claude-opus-4-8"}])],
)
state = BetaFallbackState()  # create once, reuse across turns
```